**Telling the briefing agent what to cover**

Who the reader is, which channel IDs and repositories to watch, where to post and how long the brief may be are all written in one file, `preferences.md`. It starts as a copy of the example and is then seeded into a store that is read-only to the agent:

```bash
cp preferences.example.md preferences.md
scripts/seed-preferences.sh preferences.md
```

This step cannot be left to `ant apply`, which makes only the `preferences` store. The Daily brief agent on Claude Managed Agents reads `/preferences.md` from there whenever a run begins, so changing the file and reseeding it affects the next run.